**`tier1Fields` and `tier2Fields` in the Zoom plugin's masking example**

`tier1Fields` and `tier2Fields` are the two CSS selector strings in the progressive masking example of the Form Completion Assistant use case, part of the partner-built Zoom plugin in Anthropic's knowledge-work-plugins repository. The first marks fields that a support agent never sees; the second marks fields masked by default that can be unmasked with consent. Only the first string reaches the Zoom Cobrowse SDK settings, as `maskCssSelectors`.

```javascript
const tier1Fields = ".pii-mask, [data-privacy='full']";
const tier2Fields = "[data-privacy='optional']";

const settings = {
  piiMask: {
    maskType: "custom_input",
    maskCssSelectors: tier1Fields,
  }
};
```